**Q: I'm budgeting for Claude Code in GitLab CI/CD. It's only the API tokens we pay for, correct?**

Tokens are one of two costs. The other is GitLab Runner time. Claude Code runs on your GitLab runners and consumes compute minutes, which fall under your GitLab plan's runner billing, so check that plan for details.

On the API side, each Claude interaction consumes tokens based on the size of the prompt and of the response. Usage varies with task complexity and codebase size, so expect different jobs to cost different amounts. Anthropic's pricing has the token details.

Budget for both runner minutes and tokens. Claude Code for GitLab CI/CD is currently in beta.